A DevOps engineer wrote review criteria for an agent's configuration files as a recipe: run this exact command, then read its output. Later he discovers that the command was not available in the session, and the check he cared about never ran.

With Outcomes in Claude Managed Agents (beta), a grader agent inspects the writer agent's artifact using a rubric, and that rubric should describe the goal instead of the steps. A rubric that prescribes a specific command fails silently when the command isn't available.

The better approach is to define what counts as proof. He can state the property that must hold, such as every referenced setting being defined, and require a file:line reference as evidence. The grader has the writer's full toolset, so it can find its own way to that proof without a prescribed command.